Keep the server API key of a self-hosted Claude Managed Agents deployment for administrators, because it reaches every environment in that deployment. Everyone else is kept apart by a different mechanism. Turn on single sign-on, then map those callers' groups to the `developer` role or the `user` role. This separates callers within a deployment; tenants and trust levels still need deployments of their own.